**Held-out score alone in the variant summary?**

*I've run plenty of experiments, and normally I report one number per candidate. For a Claude API eval hillclimb, can the results page beyond `report.html` do the same?*

One number is too little. The results begin with a variant table, where a variant is one version of the app scored in the hillclimb. Each variant has a single row containing a one-line description of its change, its held-out score together with the interval, its train score, and the guardrail and cost columns carried over from the hillclimb status table. Mark the best variant in that table. The case-by-case table follows it.